**Q: In a Claude Managed Agents workflow run, do I need to set up threads and prompts for each worker agent? Also curious whether they each get a separate filesystem.**

You set up neither. In Claude Managed Agents (beta), a workflow is a program that an agent writes to run many agents. Every agent in a run gets a session thread of its own, and the server creates those threads when the workflow needs them. The prompt that each agent works on comes from the workflow program.

Files are shared. All of a run's agents work with the same files, located in the session's sandbox. The separation is at the thread level, one thread per agent, while the sandbox and its files are common to the whole run.